**Q: Are the prompts in the Claude Code Migration Kit the exact ones used on Bun's Zig-to-Rust port?**

They are not. The kit's README describes its prompts as reconstructions, not transcripts. They were generalized and reviewed against real production migrations, one of which was Bun's 1M+ line Zig→Rust port.

According to the README, the real artifacts were "messier and more specific." In the Bun port, the "prompt" consisted of two things: a 576-line rulebook named PORTING.md and a one-sentence kickoff. The prompt files in the anthropics/code-migration-kit-with-claude-code repository are therefore a generalized version of that kind of process, and they should not be read as a record of what was typed during the Bun work.